**Q: I like the find, prove and patch flow in the Claude Agent SDK `pr_review_crew` recipe, but my team builds on Managed Agents. I heard there's a version for that too. True?**

That's right. A recipe titled "Unblocking Code Review with Claude Managed Agents" builds the same steps on Managed Agents. The steps are the ones from "Unblocking code review with the Claude Agent SDK", the `pr_review_crew` recipe in the Claude Cookbooks: one agent finds bugs in a pull request, a fresh agent proves each one with a failing test, and a patcher fixes each proven bug. The difference is the platform, since one recipe uses the Claude Agent SDK and the other uses Managed Agents.